# Recipe: a spending guard in front of Claude API calls (Python SDK)

**Problem.** A survey tool sends free-text answers to Claude, and some inputs are far longer than expected. The team wants to know a request's input cost before paying for it.

**Solution.** Call `client.messages.count_tokens(...)` with the model, messages and system prompt of the planned request. The result's `input_tokens` field holds the count. Multiply it by the model's input price per token. For `claude-opus-5-6`, $4 per 1M tokens equals 0.000004 dollars per token.

```python
count_response = client.messages.count_tokens(
    model="claude-opus-5-6",
    messages=messages,
    system=system,
)

estimated_input_cost = count_response.input_tokens * 0.000004
if estimated_input_cost > 0.10:
    raise ValueError(f"Input too expensive: ${estimated_input_cost:.4f}")
```

A count of 30,000 tokens gives $0.12 and trips this guard. The estimate covers input only; output tokens are charged at the model's separate output rate.

**Variation.** One step of the tool merely sorts each answer into positive or negative and must return quickly. That is the kind of simple, speed-critical task for which Haiku is intended, and the only kind it should receive. `claude-haiku-5-5` charges $0.10 per 1M input tokens and $0.50 per 1M output tokens, so the multiplier for its input estimate is 0.0000001. The call can combine a modest token limit with low effort:

```python
label = client.messages.create(
    model="claude-haiku-5-5",
    max_tokens=1024,
    output_config={"effort": "low"},
    messages=[{"role": "user", "content": "Classify this as positive or negative"}],
)
```

The 0.000004 constant belongs to `claude-opus-5-6`, so each model needs a multiplier taken from its own input price.